What If the Tactician Built This is a plugin in the Claude marketplace on claude.com, and its maker is credited as Lex from SigmaStudioz. The listing shows the developer tier as Verified. In the marketplace, that label is given to plugins from developers whose identity Anthropic has verified, so it is a statement about who the developer is. The plugin's subject is negotiation strategy.